**How can an old Claude Managed Agents session still show the whole conversation when the files the agent built are missing?**

History and files are kept on separate clocks in Claude Managed Agents (beta). The conversation history belongs to the session and lasts until you delete the session. The files live in the sandbox, which holds the filesystem and installed packages that the agent works with, and sandbox state is preserved for only 30 days.

Those 30 days count from the moment the sandbox was created. Activity doesn't extend the window, so a session used daily loses its sandbox state on the same schedule as one left alone. An old session can therefore hold a complete transcript that mentions files which no longer exist.